`max_tokens` is the Claude API parameter that may need to go up when content moderation moves from one message per request to batches of messages in one prompt, since responses can be longer. Anthropic's Python examples, both on `claude-haiku-4-5-20251001`, show the difference. The single-message function `moderate_message_with_definitions` uses 200, and the batch version uses 2048:

```python
response = client.messages.create(
    model="claude-haiku-4-5-20251001",
    max_tokens=2048,
    messages=[{"role": "user", "content": assessment_prompt}],
)
```

Here `assessment_prompt` is the moderation prompt. Whichever model is chosen has a maximum number of tokens it can output.